Source tags in the gap-surfacer skill of Anthropic's regulatory-legal plugin (claude-for-legal repository) are bracketed labels carried forward from upstream skills, for example `[Federal Register]` or `[web search — verify]`. Each one shows where a regulation citation originated. According to the skill, `verify` tags carry a higher risk of fabrication, so those citations should be checked first. Its instruction on preserving them is absolute: "Never strip the tags when surfacing gaps."